Priya runs IT at a logistics firm where the operations staff use Claude on a Team plan and four engineers work in a separate Claude Console organization. She has been planning to set up the company login twice, once for each group, and keep the two copies aligned by hand.

Single sign-on (SSO) for Claude and Claude Console avoids that duplication through a "parent organization", an entity that stores SSO settings that multiple Claude or Console organizations can share. When both of Priya's organizations are linked to the same parent, they share domain verification and SSO configuration. This arrangement is useful for any company that has both Claude (Team or Enterprise plan) and Console organizations. To make the link, an Owner of the Team organization invites the Console organization through Merge Organizations on claude.ai.